**Explaining a partly explored design space**

A report that shows fewer rows than expected, without saying why, hides the fact that some of the requested design space went unexplored. `trade-study-report` in Anthropic's Claude for Manufacturing plugin can disclose that gap only if it was recorded earlier. When one CAD parameter fails to control geometry, the design-space-explore skill therefore carries on, producing variants for the parameters that work instead of giving up the run. The parameters it could not honor are listed on the manifest as `requested_not_driving`.